**How much file access am I handing over with the server API key?**

*A contractor is building an integration against our self-hosted Claude Managed Agents deployment and asked for that key.*

All of it. A request made with the server API key can reach every file in the Files API, which matches what an administrator can reach. That covers other people's uploads and the files of every session. By comparison, a person with the `developer` or `user` role reaches only their own uploads and the files of sessions that they can read. The Files API is in preview on self-hosted servers, and requests that upload, list, read, download, or use a file need the `self-hosted-files-2026-12-09` beta, or the server returns a `400` error.